Several alumni tell a university events officer that they heard nothing about the online reunion she is running on Zoom Events. She wants a small report showing what kinds of messages the event has and whether they went out.

Her developer checks the classic OAuth scopes reference in the partner-built Zoom plugin (anthropics/knowledge-work-plugins) and finds `zoom_events_email:read`. This scope, a permission that an app requests, is described as "View emails for an event". It has an admin variant, `zoom_events_email:read:admin`, with the same description and the same two associated APIs:

- List event email types
- List event emails sent status

The first API answers which kinds of email exist for the reunion, and the second shows their sent status. Either scope lists both, so the report can be built from these two calls.